An astronomy club's website needs a year-long observing guide, longer than one request will return. The volunteer coding it in Python is unsure how the opening call differs from the call that picks up afterward.

Resumable Messages, in beta on the Claude API, uses one `resumption` parameter for both. The opening request enables the feature and has no token:

```python
with client.beta.messages.stream(
    model="claude-opus-5-6",
    max_tokens=32768,
    messages=messages,
    resumption={"type": "enabled"},
    betas=["resumption-2026-10-08"],
) as stream:
    paused = stream.get_final_message()
```

If that response pauses with an available token, the next call goes through the same Python SDK method with the same beta header. It adds the complete blocks to `messages`, if there are any, and passes the token from `paused.stop_details.resumption`:

```python
resumption={"type": "enabled", "token": paused.stop_details.resumption.token}
```

The type stays `"enabled"` on both requests, and only the resuming one carries a `token`.